**Cutting a response short in TypeScript (Agent SDK)**

Stopping Claude mid-response in the TypeScript Claude Agent SDK has two requirements. The `prompt` must be an async generator that yields `SDKUserMessage` objects, and your code must hold a reference to the return value of `query()` instead of writing the call inline in the `for await` header. That return value is the `Query` object, and awaiting its `interrupt()` method stops the response:

```typescript
const conversation = query({ prompt: messages() }); // messages() is the async generator

async function stop(): Promise<void> {
  await conversation.interrupt();
}

for await (const message of conversation) {
  if (message.type === "result") {
    console.log(message.subtype);
  }
}
```